**Two different problems behind status 500**

An error handler that maps every Claude API 500 to "internal fault" will mislabel some failures. A 500 may be an `api_error`, yet it may also be a request that hit the server's time limit before any response began. The `type` value inside the response's `error` object separates them. The recommended remedy for long Messages API calls that run out of time is the streaming Messages API. The type to look for is `timeout_error`, which also accompanies 504.